**Prompting Claude for a script that teaches**

When a video is meant to explain something, the script has to make complex information digestible, and relatable examples and thought-provoking questions help with that. A prompt to Claude can ask for exactly these qualities, with the user's subject filled in at `[TOPIC]`:

```
Develop a clear, engaging script about [TOPIC] that transforms complex information into digestible insights using relatable examples and thought-provoking questions.
```

In a video script generator that classifies topics before writing, this wording is a sample specialized prompt for the Educational category of its routing workflow.